**Q: I copied the Qt5 files for the Zoom Video SDK on Linux, but I only have names ending in `.so.5`, with no plain `.so` versions. How do I get those?**

The plain names are unversioned symlinks, which are links without the `.5` suffix that point to the versioned files. The Qt5 dependencies guide in the partner-built Zoom plugin has you create them inside `lib/zoom_video_sdk` with a loop and then list them to verify:

```bash
cd lib/zoom_video_sdk
for lib in libQt5*.so.5; do ln -sf $lib ${lib%.5}; done
ls -la libQt5*.so
```

You should see links such as `libQt5Core.so -> libQt5Core.so.5` and `libQt5Gui.so -> libQt5Gui.so.5`. The guide uses this loop as the third setup step and also gives it as the fix for the "Missing symlinks" issue.